A support technician at a retail chain is walking a store manager through switching Claude Desktop to the Enterprise Admin Console. The manager logs out from the account menu, but the **Or sign in with Claude.ai** option that should come next isn't there.

The device has a managed profile (a macOS configuration profile, Windows registry policy, or Linux `/etc/claude-desktop/managed-settings.json` file), and the fix involves two keys:

- Remove `deploymentMode` from the profile.
- Remove `disableDeploymentModeChooser` from the profile and also from the bootstrap server's response.

The second key is easy to half-fix, because it has to go from both places. The manager then chooses **Or sign in with Claude.ai** and signs in to the organization. Moving a device this way requires Claude Desktop 2.37337.0 or later.